**Q: Does Anthropic suggest a starter list of unsafe categories for moderating posts with Claude, and am I stuck with it?**

There is an example list for a social media platform, with 12 unsafe categories, meaning the types of content to flag: Child Exploitation, Conspiracy Theories, Hate, Indiscriminate Weapons, Intellectual Property, Non-Violent Crimes, Privacy, Self-Harm, Sex Crimes, Sexual Content, Specialized Advice and Violent Crimes.

You aren't stuck with it. The categories can be customized to fit your specific needs. For example, a website that wants to prevent minors from creating content could add "Underage Posting" to the list. The recommended way to arrive at your own categories is to write examples of content that should and should not be flagged, then review them.